**Plugin installs from admin-configured marketplaces without Cowork**

Admin-configured plugin marketplaces became usable on more devices in Claude Desktop v1.44121.1, dated 2026-09-02. For third-party (3P) deployments, the release added installing and updating plugins from those marketplaces on devices where Cowork isn't available. Users could do this from either of two tabs in the app: the Code tab or the Cowork tab.